`ListenerContext.uiState` is an object that the UI State and Components Specification proposes for the email-agent demo in anthropics/claude-agent-sdk-demos. `ListenerContext` is the TypeScript object passed to a listener, which is a script that handles an event such as `email_received`. The addition lets a listener read and write UI state, meaning persistent, structured data stored in a database under a state ID. Its operations match the ones that `ActionContext` provides to actions.

```typescript
interface ListenerContext {
  // ...existing methods
  uiState: {
    get<T>(stateId: string): Promise<T | null>;
    set<T>(stateId: string, data: T): Promise<void>;
  };
}
```